**What does `anthropic_beta_claude_tag_bundle_target` do, and is it safe to drop?**

I inherited a Terraform repo with a few of these next to a Slack channel resource. We're taking that channel out of Terraform but keeping it in Claude Tag.

**Answer:** Each `anthropic_beta_claude_tag_bundle_target` resource attaches a Claude Tag Bundle. Destroying one detaches that Bundle, so letting Terraform destroy them changes the channel that you meant to leave intact. To keep the attachments, replace every such resource with its own `removed` block that sets `destroy = false`:

```hcl
removed {
  from = anthropic_beta_claude_tag_bundle_target.runbooks

  lifecycle {
    destroy = false
  }
}
```

Do the same for the channel's `anthropic_beta_claude_tag_slack_channel` resource, then run `terraform apply`. The Claude Tag API behind Anthropic's Terraform provider resources is a beta for Claude Enterprise organizations only.